Mechanics use a car-diagnostics agent on a workshop tablet. Between fault-code lookups it prints short remarks on what it is checking, and the tablet client gives up if no words arrive soon. The backend calls Claude through LiteLLM, and the developer is switching it to Claude Sonnet 5.6.

Three migration steps fit, whichever model the app starts from. First, the response code handles thinking blocks, the parts of a response that hold the model's thinking, because thinking can't be turned off on Claude Sonnet 5.6. Second, the developer sets the thinking display, which is needed when an app shows thinking text or the text between tool calls, as the running remarks do. Third, the app shows progress and avoids timeouts. That step applies to apps that stream thinking summaries, use LiteLLM, or have a client that waits for text, and this one meets two of those conditions.